**`claude rm` printed "kept" and my background session is still there. Bug?**

One deliberate cause is a safeguard added in Claude Code v2.1.227. When another live Claude Code session is running inside the git worktree directory of the session you want to delete, Claude Code keeps both the session and its worktree. On the command line, `claude rm` prints `kept <id>` with the reason, which names the other session's process ID, so read that reason to see what is in the way.

In agent view, the research-preview screen opened with `claude agents`, the same situation shows `not deleted` on the row and the reason in the footer. Before v2.1.227, deleting the session removed the worktree while the other session was still working in it.